A graduate student named Priya wants to try pulling text out of photographed lab whiteboards. She has an empty notebook open and no idea what belongs in the first cells.

The Claude Cookbook notebook "How to transcribe documents with Claude" (published March 3, 2024) gives her a starting setup for the Anthropic Python SDK. The first cell installs two packages:

```python
%pip install anthropic IPython
```

The next one handles imports, the client and the model name:

```python
import base64
from anthropic import Anthropic

client = Anthropic()
MODEL_NAME = "claude-opus-5-5"
```

In that notebook, `base64` encodes image files as text for the request, `client` sends the requests, and `MODEL_NAME` selects `claude-opus-5-5` for every call. The `IPython` package lets Priya display a picture in the notebook with `from IPython.display import Image`, so she can compare the whiteboard photo with Claude's transcription.